A tech lead is tired of new hires spending a full week before they ship anything useful, and asks whether a coding tool has shortened that ramp-up elsewhere. The neobank bunq reported such a change in Anthropic's customer story about it. With Claude Code, new developers at bunq contributed meaningful code in 16 hours instead of 40. That is a 60% reduction, and the story says it speeds up product delivery across the organization. The story also describes engineering productivity as improving instantly once Claude Code was in use. When the tech lead shares these numbers with her team, she should label them as bunq's reported figures: 40 hours before, 16 hours with Claude Code.